The Haiku coding prompt for the beta advisor tool (where an executor model, here Claude Haiku 4.5, consults a stronger advisor model) has one measured gain and one measured loss, both against the tool's built-in default. On an internal Anthropic coding benchmark, a close variant raised Haiku pass rates by roughly 7.5 percentage points. The read-only carve-out in the prompt's Hard rule, which exempts commands like `ls` from requiring a prior consult, was added after that measurement. On an internal browse-comprehension benchmark (n = 1,266), a close variant cost roughly 4 percentage points of accuracy.